A mismatch between what an install stores and what setup added changes the repair path for a Claude Enterprise MCP tunnel: nothing gets revoked, and you replace the certificate authority (CA) that setup created. You detect the mismatch after serving the new certificate, by printing the install's CA fingerprint and asking an Owner to compare it against the CA that setup added. Research preview tunnels use this check from release 3.0.0 onward.